**Which fields can a vault file have? I was going to copy my memory store's `name` and `description`.**

Those fields don't carry over. For `ant apply`, the `ant` CLI command that manages Claude API resources from files, a vault is a YAML file in `vaults/` whose only fields are `display_name` and, optionally, `metadata`:

```yaml
display_name: Review vault
```

Check your CLI too. `ant apply` itself works from version 1.30.0, but vault files need 1.34.0 or later.

If you write the vault as Markdown instead, leave the body empty. In Markdown files the prose fills the kind's text field, and a vault has none, so `ant apply` refuses a vault Markdown file that has prose.